**Reference briefing: the ten-field capture checklist in `build-agent`**

Before a small business owner's task is turned into a skill, the `build-agent` skill in Anthropic's Small Business plugin gives Claude a checklist of what to capture. It appears in the file `reference/capture.md` and has ten fields:

```
Task:        <what the owner calls it>
Trigger:     <what makes them do it — a date, an email, a request>
Frequency:   <weekly, monthly, ad hoc>
Sources:     <every system, file, or inbox involved>
Sequence:    <steps, in order>
Rules:       <thresholds, exclusions, exceptions>
Judgment:    <where they decide, not the process>
Output:      <what exists at the end, and who sees it>
Never:       <what it must not do on its own>
Time:        <how long it takes by hand — this is the ROI number>
```

**Never.** This field records what the skill must not do on its own. It matches one of the two questions the file says matter most: "What would you never want this to do on its own?" The other is "What went wrong the last time this went badly?" The file's reasoning is that the hard limit and the failure mode together turn a fragile automation into one an owner will let run unattended.

**Time.** The last line holds the duration of the task when done by hand, which the checklist labels the ROI number. Claude is advised to request it explicitly, because an answer like "Two hours every Monday" is what the owner repeats when asked whether the effort paid off.

Manual time also decides where to begin when a request is too large. If a described task is really several tasks, as with "Manage my whole month-end", Claude should say so, propose a split, and start with the piece that takes the most time by hand.